Reading data from one plant against the configuration of a different plant is a failure that the Claude for Manufacturing plugin is built to avoid. The risk exists because shift boundaries, vocabulary and capability are site-scoped, so a payload stripped of its site can be interpreted under the wrong plant's settings. The file `skills/onboarding/reference/config-profile.md` is structured to prevent this exact failure, and the plugin's handoff contracts in anthropics/claude-plugins-official guard against it too by requiring each payload to carry its site.